Consider an agent on the Claude API that needs many turns to finish its tasks. A model with more capability sometimes gets there in fewer, though not always, and it costs money: the extra per task is counted against the cost limit. This is why model selection for latency looks up the Claude lineup as well as down, taking candidates on both sides of the current model.